**For self-hosted Claude Managed Agents on Google Cloud, can I omit `region` if I don't care about location? And which project gets the bill?**

`region` can't be omitted; it is required when the provider is `vertex`, the value for Claude Models on Google Cloud (Google managed). Give it either a location of Google Cloud's Agent Platform that offers your models, such as `us-east5`, or the value `global`. The bill goes to the project in `project_id`, which is also where the calls are made.

```yaml
inference:
  provider: vertex
  region: global
  project_id: my-project
  model_id_overrides:
    claude-haiku-4-5: claude-haiku-4-5@20251001
```

The `model_id_overrides` block is optional. A self-hosted Claude Managed Agents server needs it when your account has a model under an ID that differs from the one the server sends, and both IDs must name the same model.